**`report_id`**

`report_id` is a bare UUID on the Compliance API activity `ccr_agent_proxy_anthropic_oidc_token_minted`, which records identity tokens minted for the Claude Code agent proxy. It identifies a report from the Claude Tag mint broker and is present only on events whose `issuance_path` is `broker_report`. The broker creates it once per report, and delivery retries repeat it, so several events with one `report_id` are duplicates of a single report and collapse to one issuance. Issuances are counted from the broker's reports by distinct `report_id`.